**There's a status code buried in my MCP tunnel's setup output, right after `registering certificate`. Is that the thing to look up, or just noise?**

Look it up. The setup component of a Claude Enterprise MCP tunnel logs `init failed` with the cause when it fails. If a status such as 401 follows `registering certificate`, that status decides which fix applies.

On Helm, this command shows the log:

```bash
kubectl -n mcp-tunnel logs job/mcp-tunnel-setup
```

An install with another name uses that name in place of `mcp-tunnel`. After you correct the cause, run setup again, unless the fix for that error gives another step. A 400 for an archived tunnel is one such case: archiving is permanent, so you set up a new tunnel.